During a weekend game jam, Sofia is fixing bugs against a clock and would pay extra per request to get answers from her coding assistant sooner.

The option for that trade is fast mode for Claude Opus 5.5. Anthropic says it runs up to 2.5x faster, and it is offered in Claude Code and on the Claude Platform. The price is $8 per million input tokens and $40 per million output tokens, double the standard Claude Opus 5.5 rates of $4 and $20. Two conditions matter for her decision. The 2.5x figure is an upper bound, stated as "up to", so it is not a promise for every request. Fast mode is also labeled a research preview. At the fast mode rate, one million output tokens would cost $40 instead of $20.